Hana freelances, and two clients want their cloud products usable from Claude. A florist's ordering service has eight operations, while an accounting platform has about two hundred endpoints. Should both be built the same way?

The decision matrix in Anthropic's `build-mcp-server` skill (`mcp-server-dev` plugin) recommends a remote HTTP Model Context Protocol (MCP) server for both, with different tool patterns. A small SaaS API gets one tool per action. A large SaaS API, at 50+ endpoints, gets search + execute, which exposes two tools:

```
search_actions  — Given a natural-language intent, return matching actions
                  with their IDs, descriptions, and parameter schemas.
execute_action  — Run an action by ID with a params object.
```

The skill's reasoning is that tool schemas land in Claude's context window, and listing every operation of a large API as a tool floods it.